**We haven't settled on a cloud provider yet, and I'd hate to build around Claude's file-based memory and then lose it when we move. Where does it actually run?**

Seven platforms support the Claude memory tool, the feature that lets Claude keep files across conversations:

* Claude API
* Amazon Bedrock
* Amazon Bedrock (bedrock-runtime)
* Claude Platform on AWS
* Claude Models on Google Cloud (Anthropic managed)
* Claude Models on Google Cloud (Google managed)
* Microsoft Foundry

On every one of them, the tool is available through the Messages API for all models, and its status is stable. The stored files live in your own infrastructure, since Claude only requests the file operations and your application carries them out against storage you control.